A developer at a consulting firm is generating a printable report that groups Claude security controls under headings. She plans a strict enum that throws on anything unexpected.

The Compliance API's Security posture results endpoint already supplies the grouping: each control's `section` field names the section it belongs to. There are 10 values:

- `identity_access`
- `data_privacy`
- `capabilities`
- `connectors_integrations`
- `chats_desktop_mdm`
- `cowork_admin_console`
- `cowork_desktop_mdm`
- `claude_code_admin_console`
- `claude_code_managed_settings`
- `healthy_adoption`

More values can be added, so the strict enum could break the report one day. Her code should treat an unknown value as a section of its own. In practice she groups controls by the raw `section` string, maps the 10 known values to friendly headings, and prints any other value as its own heading so that its controls stay in the report.